**I'm fairly new to Claude Code, and my team already relies on SonarQube. Is there something in the Claude marketplace that connects the two?**

Yes. The Claude marketplace lists a plugin called SonarQube Agent Plugins, and its stated purpose is to integrate SonarQube code quality and security analysis into Claude Code. Both kinds of analysis, quality and security, are named in the listing's description.

The plugin comes with namespaced slash commands, a guided skill that helps you set up the SonarQube CLI (its command-line interface), and a startup check for CLI wiring. The marketplace page for SonarQube Agent Plugins also offers a link to view the plugin's source.